**Q: I run development at a small charity. We raise money through a gala, mailers, email appeals and social posts, and I can't tell which deserve more of our limited time. Could Claude help sort that out?**

Yes. "Analyze fundraising performance" is one of the tasks Claude Academy suggests trying. Claude can analyze performance across email, events, direct mail, social media, and other channels, which covers everything you listed.

The analysis aims to identify your highest-return investments and to optimize resource allocation for maximum fundraising impact. Share your results for each channel, then ask Claude which ones return the most and how to allocate your resources among them.